A greenhouse-monitoring dashboard on Claude Sonnet 5.6 has grown a pile of patch-up code for tool arguments: fill in absent fields, map stray unit names onto allowed ones, reject the rest.

Strict tool use in the Claude API addresses invalid calls at the definition. With `"strict": true` in a tool definition, each completed call matches the tool's `input_schema`, the JSON Schema object that defines its parameters:

```json
{
  "name": "get_weather",
  "description": "Get the current weather in a given location",
  "strict": true,
  "input_schema": {
    "type": "object",
    "properties": {
      "location": {"type": "string"},
      "unit": {"type": "string", "enum": ["celsius", "fahrenheit"]}
    },
    "required": ["location"]
  }
}
```

The match applies to completed calls, and it doesn't force one. Claude Sonnet 5.6 returns a 400 error for the `tool_choice` types `any` and `tool`, so leave `tool_choice` at `auto`, say in the prompt when to use the tool, and check the response for a `tool_use` block.